**A travel planner's next question hits the whole Claude cache**

A travel planning bot receives one more question from its user. It resends the same tool definitions, the same system instructions, the same destination guides and the same earlier chat, with the new turn added at the end. Nothing earlier was touched and the entries are still within their lifetime, so every cached segment is reused. In the Claude Messages API, this is the append case of prompt caching with four `cache_control` breakpoints covering tools, instructions, RAG documents and conversation history.